**Where to change How Claude participates**

**How Claude participates**, the per-channel setting that controls when Claude Tag replies in Slack, can be changed in places other than a chat request to Claude. It appears on the channel's Configure page, and an Owner or a Claude Tag admin can change it in Claude Tag admin settings at https://claude.ai/admin-settings/claude-tag. An Owner or a Claude Tag admin can also lock a channel's settings. In that case Claude declines the request in Slack, and you should ask one of them to make the change in Claude Tag admin settings.